Who decides when the agent stops for permission? At a catering company, the head chef is reachable until service ends, and after that the purchasing agent runs with nobody around.

Claude Managed Agents leaves the decision to the developer's code. A tool call with `evaluated_permission === "ask"` stays paused until the client answers it, which in TypeScript looks like this:

```typescript
await client.beta.sessions.events.send(session.id, {
  events: [
    {
      type: "user.tool_confirmation",
      tool_use_id: event.id,
      result: (await approve(event)) ? "allow" : "deny",
    },
  ],
});
```

`tool_use_id` is the `id` of the paused tool-call event. `approve()` is not an SDK function: the developer writes it to ask a person or to apply a rule. For the caterer, it can put the question to the chef during service and return false afterward, because an unattended run should answer `deny`. A version that always returns true is ruled out, as a client should never answer `allow` to every paused call.